**Troubleshooting paginated lists in Claude Managed Agents (beta)**

**Symptom: the second page request returns HTTP 400 after a user flips the sort.**
The `page` parameter holds a cursor, an opaque marker returned by an earlier response. Each cursor encodes the `order` (`asc` or `desc`) of the request that generated it, on endpoints that support sorting. A cursor from an `asc` request is rejected when it is sent with `desc`, and the reverse fails too. Discard stored cursors whenever the sort direction changes, and fetch a fresh first page.

**Suspicion: changing the page size or a filter broke the cursor.**
Neither is the cause. `limit` and filter parameters are allowed to change between paginated requests. Look at `order`, the one parameter that has to match.

**Symptom: a loop returns fewer items than exist.**
Check the SDK language. Python and TypeScript let you iterate the list result directly and fetch later pages for you by following `next_page`. In the other Anthropic SDKs, the plain result covers one page, and the auto-paginating iterator is reached through a separate method.

**Symptom: a generic helper finds no `next_page` when listing Models or Message Batches.**
Those endpoints, along with several in the Admin API, page differently. Send `after_id` or `before_id`, and read `has_more`, `first_id` and `last_id` from the response.

**Symptom: `has_more` shows up beside `next_page`.**
This is expected on some endpoints that use `page` cursors. Because the field set differs by endpoint, confirm it on that endpoint's reference page.